**Q: In the Claude app, Fable 5.2 quietly hands certain blocked prompts to Opus without me setting anything up. I'm moving the same prompts to the Claude API, so I get that for free, right?**

No. On the Claude API, automatic model switching for Claude Fable models (Fable 5.2, Fable 5.1, and Fable 5) is not active by default. The Claude apps behave the opposite way: switching turns on the first time you select a Fable model and stays on unless you disable it. The app's handoff is also visible, with a notice and a label naming the model that answered.

An API integration gets that handoff, called a fallback, only after you opt in and configure it. Until then, a request blocked by Fable's safeguards comes back as a 200 response with a stop reason.